**Q: My channel lists a `reply` tool and Claude Code sees it. Which part of my TypeScript server runs when Claude uses it, and what should it return?**

The `CallToolRequestSchema` handler runs whenever Claude invokes a tool. Check the tool name, read the arguments, send the message, and return a text result:

```ts
mcp.setRequestHandler(CallToolRequestSchema, async req => {
  if (req.params.name === 'reply') {
    const { chat_id, text } = req.params.arguments as { chat_id: string; text: string }
    send(`Reply to ${chat_id}: ${text}`)
    return { content: [{ type: 'text', text: 'sent' }] }
  }
  throw new Error(`unknown tool: ${req.params.name}`)
})
```

Here `send()` is your own outbound function, such as a POST to your chat platform. Any tool name other than `reply` throws an error. The schema is imported from `@modelcontextprotocol/sdk/types.js`. Channels, MCP servers that push events into Claude Code sessions, are in research preview.